**Q: Our incident response usually takes a few days from alert to action. Does Anthropic's security advice say anything about that?**

It does, and it says that pace is too slow. The seventh recommendation in Anthropic's post "Preparing your security program for AI-accelerated offense" is titled "Shorten your incident response time". The reasoning is stated in two sentences: "Exploits can appear within hours of a patch. Response processes that take days are too slow." Under that heading the post offers several ideas for speeding up, including automated first-pass investigation of every alert, handing incident bookkeeping to models, and setting up emergency change procedures before they are needed.